**Q: Can I switch Claude to SCIM now, hit save, and sort out the IdP assignments afterward?**

Don't do it in that order. After you select Just-in-time (JIT) provisioning or SCIM directory sync in Claude or Claude Console, clicking "Save changes" triggers the initial provisioning. Any users who aren't properly assigned to your Anthropic application in the Identity Provider (IdP) at that moment will be deprovisioned from the organization.

Confirm first that all users are assigned in the IdP. Then either save, or toggle on **Enable group mappings** and configure your groups. Where it's available, the admin console previews what the sync will change before applying it, including how many members will be removed. Review that preview, and cancel if the removal count is higher than you expect.